Sofia looks after the automated support agent at a bike accessories shop. Too many chats still get passed to humans, and she can't tell which problem matters most. She also fears that rewriting the agent's instructions could make things worse for customers.

The Richpanel AI connector for Claude, from the Claude marketplace, addresses both worries for teams on the Richpanel helpdesk. To show what to fix next, it gives a ranked list of what is holding back the autonomous resolution rate, the share of conversations the AI resolves on its own, along with sample conversations. For changing the AI safely, Richpanel says the connector lets users edit the AI's instructions in a private draft and test them. Sofia asks Claude for the ranked list, reads the samples for the top item, then edits the instructions in a private draft and tests her change.